**Q: I administer a team that uses the Claude desktop app, and everyone sets up the same SSH dev machines by hand. Can I hand out those connections centrally, and can people mess with them afterwards?**

Use the `sshConfigs` setting. It adds SSH connections to the Desktop environment selector, and administrators rely on it to distribute shared connections to a team. The desktop app reads the key from user settings (`~/.claude/settings.json`) or from managed settings, the ones your organization deploys. By default, managed connections come from one managed source.

Users have limited control over a managed connection. They can select it and set their own **Worktree folder** for it. Inside the app, they can't edit its other fields or delete it.